A checklist on a whiteboard at a community-theater ticketing startup shows what is "in git" and what is not. Agents have a tick. Beside skills, vaults and memory stores there are question marks, since nobody knows whether those can live in the repository too.

They can. `ant apply`, a command of the Anthropic CLI (`ant`), is the recommended way to keep six kinds of Claude Platform resource as version-controlled files:

- agents
- environments
- skills
- memory stores
- vaults
- deployments

Every question mark on the whiteboard falls within that list, and environments and deployments can be added to it. One detail affects how the team writes the files: each resource kind has its own file layout. A file written for an agent is therefore not a template for a vault or a skill.